An office manager at a small architecture studio likes to know exactly what a tool contains before she adds it to Claude. A colleague has asked for a way to make renderings from their MegaScenes library bigger for print, and she wants to see what comes in the package and what it talks to. The Claude marketplace page for the Image Upscaler plugin answers this under the heading "What's included", which lists two components. The first is Megascenes Upscale, which connects to megascenes.com. The second is `image-upscaler`, described as for use whenever a person asks for an image to be upscaled, enlarged, enhanced, sharpened or made higher resolution, for print or a large screen. The manager can therefore tell her colleague that the plugin has two parts and that the outside site it names is megascenes.com.